**What the zero in the error message means**

Setting up a ferry timetable bot, a developer gets a 400 `invalid_request_error` and searches in vain for "error code 0":

```
allowed_domains.0: IP addresses are not supported; provide a plain hostname like "example.com"
```

The number is a position. When a domain in a `web_search` or `web_fetch` list breaks a format rule, Claude Managed Agents (beta header `managed-agents-2026-04-01`) names the list and the zero-based position of the bad domain. Here that means the first item of `allowed_domains`, the list of the only hosts the tool can reach:

```python
{"name": "web_fetch", "allowed_domains": ["192.0.2.10", "example.com"]}
```

Position 0 holds an IP address, which domain lists do not accept in any form. Replacing it with the ferry operator's domain name resolves this error. Because counting starts at zero, a message with `.1` would refer to the second item and `.2` to the third.